**Q: We list Managed Agents session events on the Claude API today and are adding AWS and Google Cloud. I assume each cloud has its own version and beta header values?**

No, those two headers stay the same. A List Events request for a Claude Managed Agents session (beta) sends this pair on the Claude API, on Claude Platform on AWS and on Google Cloud (Anthropic managed):

```bash
-H 'anthropic-version: 2026-10-21' \
-H 'anthropic-beta: managed-agents-2026-04-01'
```

Three other things change:

- **Base URL:** `api.anthropic.com`, `aws-external-anthropic.$AWS_REGION.api.aws` or `claude.googleapis.com`.
- **Authentication:** an Anthropic API key as a bearer token, AWS SigV4 signing, or a Google access token as a bearer token.
- **Workspace:** the AWS request names it in the `anthropic-workspace-id` header, while the Google Cloud request puts it in the URL path.